Automating routine quotes was the scope of World Wide Technology's initial launch of Claude in sales operations, known at WWT as Sales Ops. The stated benefit is that it "frees our advisors to focus on the complex, high-value work that needs a human touch." That account, which presents the shift in how the team spends its time as only starting, comes from Greg Schloemann, a VP in WWT's AI Transformation Office, quoted in Anthropic's case study.